Two problems facing AI-native startups are technical debt piling up in an MVP codebase that AI generated, and the difficulty of telling real product-market fit apart from early hype. For the first, Anthropic offers practices in architecture, scope, and security. For the second, it offers a measurement framework. Both are part of "The founder's playbook," which Anthropic published on May 14, 2026.